Adding somewhere for Claude to keep notes does not require rethinking an agent's existing tools. A long-running agent risks losing facts each time its context window resets, and the remedy is a store that Claude writes to and later reads back. On Claude Platform this store operates independently of the other tools and alters nothing about how they behave. The tool providing it is the memory tool.